Each pull request on a film-festival submissions tool gets its own preview deployment with a new URL. The developer wants the CI job to tell Anthropic about that URL automatically, so that every preview receives Claude Managed Agents notifications. He finds `client.beta.webhooks.unwrap()` in the SDK and goes looking for a sibling method that creates endpoints.

There is no programmatic endpoint-management API for Managed Agents webhooks yet. The `unwrap()` method verifies and parses deliveries that arrive. Registration happens in the Console, at Manage -> Webhooks. A person enters an HTTPS URL on port 443 with a publicly resolvable hostname, picks the `data.type` values to subscribe to, and stores the `whsec_` signing secret, which is shown once at creation.

Since each endpoint takes a manual step, one long-lived staging URL registered in the Console suits this team better than a URL per preview.